Sign-off and record retention close out the rebalance memo: the advisor's name and date are entered, and so are those of a reviewer or chief compliance officer (CCO) when one is required. A footer then directs that the memo be kept according to the firm's books-and-records policy, citing Rule 204-2. Both the Approval table and that footer come at the end of the Rebalance Rationale Memo template in Anthropic's Claude for Financial Advisors plugin.